While closing the month, a staff accountant finds two flagged problems: one transfer has no dollar value, and one token appears to have been sold in greater quantity than it was ever bought. TRES Finance reports both as financial issues from the cost basis calculation, and the tres-cost-basis skill in its Claude Code plugin explains the types.

The first is `missing_fiat`: a sub-transaction has no fiat price. This affects the accuracy of cost basis, and it can be resolved with a bulk fiat edit, which sets unit prices for an asset over a date range. The second is `negative_balance`: inventory went below zero because more was sold than acquired. The usual meaning is that inflow transactions are missing. The accountant can fix the first by supplying prices, while the second sends her looking for incoming transactions absent from the ledger.